`srt-proxy`, the mode of Anthropic's Sandbox Runtime that runs the HTTP proxy on its own with no sandboxed child, uses fixed limits to bound the memory and CPU a client can make it spend. It also bounds how long a TLS-terminated CONNECT tunnel keeps its slot while no request is moving on it. Plain connections fall outside these time bounds. They have no deadline for the request head, no idle deadline and no cap on their number, so a client that sends nothing, or only half a request head, can keep one open indefinitely.